**Permission policies from the custom tool author's side**

A custom tool in Claude Managed Agents is one that your application executes. The agent emits an `agent.custom_tool_use` event, and when the call is allowed your code runs the tool and returns a `user.custom_tool_result` event. Prebuilt tools and MCP tools differ, since your application does not handle those calls as custom tools.

Custom tools accept the same three `permission_policy` types as the agent toolset and MCP toolsets:

- `always_allow` lets the call proceed automatically.
- `always_ask` pauses the session until the client approves.
- `auto` has the server evaluate each call, which is then run, denied or paused for approval.

Set no policy and a custom tool gets `always_allow`. For a built-in tool that policy means the tool executes. For a custom tool it means the call is delivered to your application marked `allow`, and execution is up to you.

That division of labor holds under every policy. Take a custom tool that restarts a build server. The code that performs the restart is yours, so the check belongs in that code: read the event's `evaluated_permission`, and act only if the call is allowed. A handler that runs the tool on every `agent.custom_tool_use` event ignores the permission outcome.

When a custom tool call is waiting for approval, the answer is a `user.tool_confirmation` event. Its `tool_use_id` holds the event ID of the triggering `agent.custom_tool_use` event, which starts with `sevt_`. A `toolu_` ID is the wrong value, despite the field's name.

```json
{ "type": "user.tool_confirmation", "tool_use_id": "sevt_build42", "result": "allow" }
```

The identifier rule is identical for `agent.tool_use` and `agent.mcp_tool_use` events, so one function can build confirmations for all three.